Museum visitors scan an exhibit code and get a two-sentence caption from Claude Sonnet 4.5. The Messages API request never asks the model to reason first, and its output cap is just large enough for the caption.

On Claude Sonnet 5.6, thinking is always on, even in requests that don't ask for it. Code that ran without thinking moves to adaptive thinking at `low` effort:

```json
{
  "model": "claude-sonnet-5-6",
  "output_config": { "effort": "low" }
}
```

This fragment shows only the model and effort fields. The developer also raises the output limit, `max_tokens`, and updates the response code to handle thinking blocks, the parts of a response that carry thinking. If the app shows visitors thinking text or the text between tool calls, it sets the thinking display as well. These steps apply whichever Sonnet or Haiku model the code starts from.